On rollout morning at an insurance company, hundreds of developers try to sign in through the Claude apps gateway, and many can't start the sign-in at all. The whole office leaves the network through one shared address.

The gateway applies a per-IP rate limit to its unauthenticated device-authorization endpoint, where the device-grant sign-in flow begins. The keys are `rate_limits.device_authorization.max` and `rate_limits.device_authorization.window_seconds`, with defaults of 30 and 600. Behind a shared egress IP or NAT, all those developers count against one address, so a large organization should raise the limit. This example doubles the default, and the right number depends on the size of the rollout:

```yaml
rate_limits:
  device_authorization:
    max: 60
    window_seconds: 600
```

Developers who are already signed in aren't throttled by this setting. These limits apply only to the device-grant sign-in flow and not to `/v1/messages` inference.